**Why the `.Select(b => b.Value)` step?**

*I know LINQ well. For a succeeded Claude batch item in C#, I was about to write `ok.Message.Content.OfType<TextBlock>()`, but our existing code has a `Select` in front of it. What's that for?*

It unwraps each content block. In the Anthropic C# SDK, printing the text of a succeeded Message Batches result takes three moves: `.Select(b => b.Value)` gets the value out of every block in `ok.Message.Content`, `.OfType<TextBlock>()` keeps the text blocks, and `.Text` gives you the string. Both operators come from `System.Linq`, so import that namespace.

```csharp
if (item.Result.TryPickSucceeded(out var ok))
{
    foreach (var text in ok.Message.Content.Select(b => b.Value).OfType<TextBlock>())
    {
        Console.WriteLine($"{item.CustomID}: {text.Text}");
    }
}
```

`item` comes from the `await foreach` over `ResultsStreaming(batch.ID)`.